A developer who wants one course spanning API requests, prompt evaluations, prompt engineering, tool use, Retrieval Augmented Generation (RAG), Claude's features, Model Context Protocol (MCP) and agents can find all eight subjects together at academy.claude.com. Each subject has its own module, and they appear in that order. The Claude Academy course that holds them is titled "Claude with Amazon Bedrock".